Say a fresh read shows that a Claude Tag Bundle, which gives Claude tools in Slack, holds only `plugin_01Hq3vX8kZcN2mB7pR4tY9wL`, and a second plugin should join it. Send both IDs, because the submitted list takes the place of the old one. Leaving an ID out removes that plugin. The Python SDK method in the Claude Tag API (beta, Claude Enterprise only) is `plugins.update`, and it returns the resulting list in `plugin_ids`:

```python
client = anthropic.Anthropic()

result = client.beta.organization.claude_tag.bundles.plugins.update(
    "capp_011CZkZjLP1cWxj5EtMmdgbq",
    plugin_ids=["plugin_01Hq3vX8kZcN2mB7pR4tY9wL", "plugin_01Mr2wP7sU3aJ8vX5cY6nS9t"],
)

for plugin_id in result.plugin_ids:
    print(plugin_id)
```